`client.beta().sessions().resources().list(session.id())` returns the resources on a Managed Agents session in the Anthropic Java SDK. Each entry in `.data()` is a discriminated union, meaning one wrapper that holds one of several variants. Test with `isFile()` before `asFile()`, or with `isGitHubRepository()` before `asGitHubRepository()`, then call `id()` and `_type()` on the unwrapped object.

```java
var listed = client.beta().sessions().resources().list(session.id());
for (var entry : listed.data()) {
    if (entry.isFile()) {
        var fileResource = entry.asFile();
        System.out.println(fileResource.id() + " " + fileResource._type());
    } else if (entry.isGitHubRepository()) {
        var repoResource = entry.asGitHubRepository();
        System.out.println(repoResource.id() + " " + repoResource._type());
    }
}
```